**We're sorting out which tools belong in our AI setup. How does Loopio position its Claude plugin in that picture?**

Loopio's Claude Marketplace listing presents the plugin as a way to "make Loopio a native part of your AI tech stack," and says that doing so provides "a governed backbone for your sales and response workflows." Those are Loopio's own terms for the role of its AI-powered RFP and proposal response platform alongside Claude. In practical terms, the same listing describes Claude reaching your Loopio content Library and Projects, answering from approved content, and saving refined answers to project entries. An active Loopio subscription is a prerequisite.